A mobile developer named Tomás pastes the same three paragraphs about Claude Code into chat, his pull requests and his weekly update, and gets little response anywhere. The Claude Code champion kit, a guide for people who help colleagues adopt the tool, pairs each location with its own purpose and format:

- A `#claude-code` or general engineering channel suits discoveries, prompts and "today I learned" moments. Post a screenshot with one or two sentences.
- Pull-request descriptions show the approach on real code. One line is enough, such as "Claude and I did this refactor; happy to walk through the approach."
- Standups or weekly updates normalize usage with leads and skip-level managers. Give one sentence describing one concrete outcome.
- A team wiki holds durable patterns, custom skills and `CLAUDE.md` examples. Write a short page and link it from the channel topic so it stays discoverable.